Choosing a model for a Messages API request that uses remote Model Context Protocol servers means picking from a fixed list. The Haiku options are `claude-haiku-4-5-20251001` and `claude-haiku-5-5`. Sonnet offers `claude-sonnet-4-6`, `claude-sonnet-5`, `claude-sonnet-5-5` and `claude-sonnet-5-6`. For Opus there are `claude-opus-4-5-20251101`, `claude-opus-4-6`, `claude-opus-4-7`, `claude-opus-4-8`, `claude-opus-5`, `claude-opus-5-5` and `claude-opus-5-6`. Mythos contributes `claude-mythos-preview`, `claude-mythos-5`, `claude-mythos-5-1` and `claude-mythos-5-2`, and Fable adds `claude-fable-5`, `claude-fable-5-1` and `claude-fable-5-2`. These are the supported models of Claude Platform's MCP connector, which is in beta.